**Questions and Answers: Identifiers in `anthropic_beta_rbac_group_member`**

In the Anthropic Terraform provider, `anthropic_beta_rbac_group_member` ties a User to an RBAC Group. Several IDs surround this resource, and these answers sort out which goes where.

*Which values do I write myself?*
Two required Strings: `rbac_group_id` for the RBAC Group's ID and `user_id` for the User's ID. In the provider's example, the group ID is a reference to a separate group resource, while the user ID is a sample literal beginning with `user_`:

```terraform
resource "anthropic_beta_rbac_group_member" "example_beta_rbac_group_member" {
  rbac_group_id = anthropic_beta_rbac_group.example_beta_rbac_group.id
  user_id       = "user_01WxYzAbCdEfGhJkMnPqRsTu"
}
```

*What happens if I point the block at a different group or a different User?*
Terraform replaces the resource. An in-place update is not possible for either argument, so the resource is destroyed and re-created.

*What can I read back from the resource?*
Three read-only String attributes are exposed. The User's email is in `email`, the User's ID is in `id`, and `created_at` gives the time the User was added to the RBAC Group as an RFC 3339 timestamp.

*Is the `id` attribute what I pass when importing an existing membership?*
Not on its own. The `id` attribute holds the User's ID, while the import ID takes the form `<rbac_group_id>/<user_id>` and names both sides of the membership:

```shell
terraform import anthropic_beta_rbac_group_member.example_beta_rbac_group_member '<rbac_group_id>/<user_id>'
```